Organizers of a regional music festival want a simple phone app that attendees and remote fans can open during the show. Their developer wonders how the app should react when a broadcast starts, ends or runs with poor quality. The Zoom plugin in Anthropic's knowledge-work-plugins GitHub repository (`partner-built/zoom-plugin`) has a Video SDK Flutter guide whose "event companion app" scenario fits. It describes a lightweight mobile client for live events. To adapt the user experience, the app uses two kinds of information: live stream/session status, and quality telemetry, meaning measurements of quality. The developer would keep the Flutter client light, read the status to learn the state of the stream or session, read the telemetry to learn how well it is performing, and adjust the interface based on both.